Organization, workspace, scope, client ID, base URL and Console URL make up what a developer can rewrite on a profile of the `ant` CLI for Claude Platform, where a profile is the name a sign-in is stored under. Their exact key names are `organization_id`, `workspace_id`, `scope`, `client_id`, `base_url` and `console_url`, six in total, and `ant profile set` is the subcommand that writes them. A new workspace value still needs another `ant auth login` under that profile before a token exists for it.